**Q: What arguments does `claude ultrareview` take? I need to target a PR sometimes and a specific base other times.**

Claude Code's `claude ultrareview` subcommand, which runs the research-preview cloud code review non-interactively, handles both:

```bash
claude ultrareview
claude ultrareview 1234
claude ultrareview origin/main
```

With no argument, it reviews the diff between your current branch and the default branch. If no merge base exists, it falls back to reviewing the whole repository, as `/code-review ultra` does. A number, such as `1234`, reviews that pull request on `github.com`. A branch name, such as `origin/main`, is used as the base to review against, handled the same way as in the interactive command.